Limble CMMS is the worked Tier 1 example (a vendor MCP server already exists) in the access ladder of Anthropic's Claude for Manufacturing plugin. It is not one of the plugin's four supported connectors, but Limble publishes a hosted MCP server at `mcp.limblecmms.com`, authenticated with an API client ID and secret, so nothing needs building. A Limble admin generates the credentials in Limble's admin settings, and they go into connector settings, not into the conversation. Once connected, it gives assets, maintenance work orders, maintenance history and PM schedules.